**One shared role, two different second checks**

Holding the Organization Admin role is the common condition behind two Claude Console controls for Enterprise Frontier Safeguards (EFS). Beyond the role, the checks differ. Accepted EFS terms are what **EFS eligible** depends on, and your Anthropic account team handles it if role and terms are in place yet nothing shows. Having **Organization** selected on the **Data retention** page is what **Encryption keys** depends on. For that control, turn to the account team or support once a day has passed since you gained EFS access and it remains absent.